**Q: Claude Desktop just showed "Auto mode switched to its built-in safety check for this session" and now nothing's moving. Did I break something?**

You can keep working. The message concerns the safety check that reviews Claude's actions in Auto mode and blocks risky ones; for this session, Auto mode is using its built-in check. If the words appear on a card in Code, the turn pauses until you select **Continue**, which would explain the stall. When your organization runs Claude Desktop on third-party (3P) with an LLM gateway, pass the message on to whoever manages the app or the gateway.